Python's built-in `next()`, given a generator over `msg.content`, extracts the text of a succeeded result from the Claude Message Batches API. The generator keeps only blocks whose `type` is `"text"`, and `next()` returns the `text` of the first match. Its second argument, `""`, is the fallback: a message with no text block produces an empty string.

```python
for result in client.messages.batches.results(batch.id):
    if result.result.type == "succeeded":
        msg = result.result.message
        text = next((b.text for b in msg.content if b.type == "text"), "")
        print(f"[{result.custom_id}] {text[:100]}")
```